**Which credential goes in the Authorization header when I list memory versions on Google Cloud (Anthropic managed)? My Anthropic API key?**

Send a Google Cloud access token from your application-default credentials. The `gcloud auth application-default print-access-token` command prints one, and shell substitution drops it into the header as a bearer token. A full call to the beta List Memory Versions endpoint looks like this:

```bash
curl https://claude.googleapis.com/v1/projects/$ANTHROPIC_GOOGLE_CLOUD_PROJECT/locations/global/workspaces/$ANTHROPIC_GOOGLE_CLOUD_WORKSPACE_ID/invoke/v1/memory_stores/$MEMORY_STORE_ID/memory_versions \
    -H 'anthropic-version: 2026-10-21' \
    -H 'anthropic-beta: agent-memory-2026-07-22' \
    -H "Authorization: Bearer $(gcloud auth application-default print-access-token)"
```

The header has the same `Authorization: Bearer` shape as on the Claude API, where `$ANTHROPIC_API_KEY` fills it. On Google Cloud (Anthropic managed) the token comes from gcloud.